`response.to_json()` in the Anthropic Python SDK shows the full response from a Claude API request that used the code execution tool. In the printed content, `server_tool_use` blocks hold the commands Claude ran, and they are interleaved with their tool result blocks. Claude's text comes after them.

```python
client = anthropic.Anthropic()

response = client.messages.create(
    model="claude-opus-5-6",
    max_tokens=4096,
    messages=[{"role": "user", "content": "Run code to find the variance of [3, 9, 27, 81]"}],
    tools=[{"type": "code_execution_20250825", "name": "code_execution"}],
)

print(response.to_json())
```